**Q: I'd like to stop teammates from switching models in Claude Code, and also log every model change. Is one hook enough?**

You need two events. `PreModelSwitch` fires before Claude Code applies a model switch that the user or a client requested, and a hook on it can block the switch. `PostModelSwitch` fires after the session's model changes.

Their coverage differs. `PreModelSwitch` is tied to requested switches, while `PostModelSwitch` also includes changes that Claude Code makes on its own, such as restoring the model when you resume a session. For blocking, use `PreModelSwitch`. For a log that also captures the changes nobody requested, use `PostModelSwitch`.